**Originals and copies in the Compliance API Activity Feed**

The Activity Feed of Anthropic's Compliance API, read with `GET /v1/compliance/activities`, can serve a parent organization that has several linked organizations under it. Sign-ins, sign-outs and some setting changes are recorded once, for the parent organization. That record is the original. For each linked organization that the activity applies to, the feed also writes a copy. A copy is a separate entry: it carries its own `id`, and its `organization_id` names the organization that received it.

Three groups of activity types are copied, and no others.

Successful sign-ins and sign-outs go to the organizations that the member belongs to. The types are `sso_login_succeeded`, `magic_link_login_succeeded`, `social_login_succeeded` and `user_logged_out`.

Failed sign-ins are matched by email address. An `sso_login_failed` or `magic_link_login_failed` activity is copied to the organizations of the member who has the address that was used.

Security setting changes reach every organization that the setting governs. The types are `org_sso_toggled`, `org_domain_sso_enforcement_updated`, `org_connector_domain_guard_updated` and `org_compliance_api_settings_updated`. One exception concerns where the change was made: when it came from one organization's settings page, that organization holds the original activity and gets no copy.

The key that makes the request determines which entries come back. A key restricted to one organization reads that organization's copies. A key for the parent organization never receives copies, and adding an `organization_ids[]` filter does not change that. A parent key reads the originals when the filter is omitted.

Copies are not created retroactively. Any activity from before December 2026 has none.